When "Thinking…" never shows up in Linear after an @mention, the setup guide for the Linear × Claude Managed Agents bridge diagnoses a Linear webhook that isn't getting through to the bridge. Two things should be checked: the webhook URL configured on the Linear app, and whether ngrok, the tunnel providing the public URL, is still running. The bridge's log can reveal another cause. If another workspace installed first, or this workspace is missing from `LINEAR_ALLOWED_ORG_IDS`, the log shows `ignored event from org …`.